CLAUDE.md and CLAUDE.local.md files, which give Claude Code persistent instructions, load at different times depending on where they sit relative to the working directory. Files in the directory hierarchy above the working directory are loaded at launch. Files in subdirectories are handled differently: they load on demand and not at launch.